Tomasz wants to ask a colleague for help with a remote server that Claude Desktop won't connect to. All he has to paste into chat is a one-line summary, and his colleague replies that it isn't enough to go on.

Claude Desktop lets him open the complete error after an SSH connection fails, and there are two places to read it:

- On the error card, select **View details**.
- Under the **Test connection** button, open **Technical details**.

Either route lets Tomasz read the full error rather than the short version. The **View details** panel can be useful for more than reading: if it contains an `ssh` command, he can run that command in a terminal on his computer to see whether the connection also fails outside Claude Desktop.